**Q: I assume I still have to list my repo's skills in the `skills` field of the agent definition, even after mounting the repo?**

No. In Claude Managed Agents (beta `managed-agents-2026-04-01`), skills discovered from a mounted GitHub repository arrive with the repository, not with the agent definition. You don't upload them, you don't set a `skills` field on the agent, and you don't track skill versions.

The agent can be defined without any reference to skills. When a session mounts the repository, the skills under its root `.claude/skills/` directory are picked up at session start, and the agent gets whichever ones are on the branch you checked out. The session must run on an Anthropic-hosted `anthropic_cloud` environment, since self-hosted sandboxes don't clone GitHub repositories.